**Moving RAG code to Managed Agents: where do the search results go?**

*With the Claude Messages API I put `search_result` blocks in the user turn. Can I do the same in a `user.message` event with Managed Agents?*

Managed Agents doesn't accept them there. A `search_result` block, which packages your own content with a source and title, is allowed in Managed Agents only inside a tool result, for example a `user.custom_tool_result` event. The `user.message` event is not a valid place for it.

The Messages API is more permissive, taking these blocks both in tool results and directly in user messages, so code that relies on the user-message route needs restructuring. Have a custom tool return the retrieved content as search results. Every such block in Managed Agents also needs `citations` with `enabled` set to `true`.